Paging needs no extra code when you walk through a Claude Tag Bundle's credentials in Python, because the `for` loop requests further pages on its own. Results arrive newest first, and entries that someone added in claude.ai or elsewhere outside the API appear too. Use the output to audit a Bundle or to look up a credential's ID.

```python
client = anthropic.Anthropic()

for credential in client.beta.organization.claude_tag.bundles.credentials.list(
    "capp_011CZkZjLP1cWxj5EtMmdgbq"
):
    print(credential.id, credential.display_name)
```

The method, in the Claude Tag API (beta, Claude Enterprise organizations only), is `credentials.list`, and it takes the Bundle's `capp_` ID.